**Why a Claude Code cloud session may open in auto mode**

A cloud session that comes up in auto mode without anyone choosing that mode may have been launched by the `/autofix-pr` command. Auto mode became the starting mode for that command's cloud session with version 2.1.359 of Claude Code on January 5, 2027. The default gives way only where auto mode has been turned off.